Editors at a trade magazine want to read the first part of a long feature from Claude Opus 5 before they approve writing the rest. Approval may come in ten minutes or after a weekend, so the developer must decide what to store in the database.

Resumable Messages, in beta with the `resumption-2026-10-08` header, let a paused turn continue in a later request. Save four things for that: the request itself, the complete blocks returned so far, the latest `container` ID if a response returned one, and the most recent resumption token from `stop_details.resumption`.

The token expires after 24 hours, so a Monday approval of a Friday draft comes too late for it. For cases like that, also store any incomplete text, found in `incomplete_content` or the stream events. The app needs it if the turn has to be continued without a token.